For an overview of everything uploaded to an account through the Claude Platform Files API, no filter is needed. That broad view is the wrong tool for collecting the results of one Claude Managed Agents session, because it is not limited to the files that the session placed in `/mnt/session/outputs/`. The difference comes down to one parameter of the List operation. Sent as plain `GET /v1/files`, List covers all uploads on the account; the session-specific view appears only when `scope_id` is supplied.